Facing an unfamiliar area of law on a clinic case, a student sits in front of a research database with no idea which terms to type or which statutes might govern the client's problem.

The Research Roadmap agent in the `legal-clinic` plugin of Anthropic's Claude for Legal is built for that starting point. It runs with one command:

```
/legal-clinic:research-start
```

Research Roadmap suggests statutes to check, case law areas to look into, and Westlaw search terms. Its output is leads, not citations. The student therefore uses the suggestions to direct her own searching, then finds and verifies the actual authorities before citing anything. That fits the rule for all Claude for Legal plugins: each output is a draft for attorney review, and a lawyer verifies whatever is relied on.